**Detecting memory changes without downloading the text**

A client of Claude API memory stores (beta) can tell whether a memory has changed by comparing its size and hash, both of which appear in every memory object. They are the fields `content_size_bytes` and `content_sha256`. The text itself may be missing: after a call to Update a Memory with default settings, `content` comes back as `null`. That happens because update operations default the `view` query parameter to `basic`, and `view=basic` responses leave the content out.